**A session was deleted several minutes ago and the Compliance API Activity Feed still has no `ccr_session_deleted` entry. Other events show up fast. Bug?**

Probably not, because that type is a known exception. The general rule for the Activity Feed (`GET /v1/compliance/activities`) is that an activity becomes queryable within 1 minute of occurring, which matches what you see for other events. Two cases fall outside that rule. Some `ccr_session_deleted` activities take longer to appear, and Security posture activities can take longer as well. For those two, an entry that is missing after a minute may still arrive, so query again later before treating it as absent.